**The life of one approval in Claude Managed Agents, as a set of states**

A custom tool runs in your application, and a call whose `evaluated_permission` is `ask` needs approval first. It helps to track such a call through explicit states.

*Waiting for a person.* The `agent.custom_tool_use` event has arrived and someone is deciding. During this time an interrupt can close the call.

*Confirmation sent.* The client has sent `user.tool_confirmation`. The simplest client now runs the tool and sends `user.custom_tool_result`. That sequence has a flaw: if an interrupt closed the call while the person was approving, the tool executes anyway. The response status cannot reveal this, because confirming a closed call also yields HTTP 200.

*Echo seen.* The server has repeated your `allow` on the stream. A closed call never reaches this state, since its confirmation gets no echo. A client that real users depend on runs the tool only from here. The echo may be held until the turn's earlier tool calls are answered, so the client goes on answering those calls while it waits.

*Recovered after a reconnect.* The value of `evaluated_permission` does not record your decision; an approved call continues to show `ask`. A reconnecting client therefore searches the session's events for the confirmation that it sent earlier. In `events.list()`, a confirmation counts only if it has a `processed_at`. When such a confirmation exists, the client does not confirm again and sends only the result.

*Closed.* A result that you did not send, or the end of the call's thread, shows that the call closed before you ran it. Skip it.